`GET /v1/organizations/plugins/{plugin_id}/shares` is the List Plugin Shares endpoint of the Claude API. It takes the ID of a Plugin in the `plugin_id` path segment and returns the shares that the owner of that member-owned Plugin has given. The results are ordered by when each share was granted, with the most recently granted share first.

```
GET /v1/organizations/plugins/{plugin_id}/shares
```